**Troubleshooting customer-held keys and buckets for EFS on Google Cloud**

These entries are for platforms serving Claude Models on Google Cloud (Google managed) with Enterprise Frontier Safeguards (EFS), a beta feature that stores retained prompts and responses in a Cloud Storage bucket. They cover end customers who hold their own key and bucket, which the platform sets on the customer's user profile through the beta data controls API.

**Setting the key or bucket returns a 400 error.** Two conditions must be met before the setting is accepted. The end customer has to prove ownership of the Google Cloud project holding the key or bucket, and Anthropic has to approve the end customer. Check whether either is still outstanding.

**The data controls calls return a 404 error.** Take this to your account team.

**It is unclear which credential to use.** Updates are made with an access token belonging to a user or a service account that has the admin role in your Anthropic organization.

**Requests fail, or nothing reaches the customer's bucket.** Look at the project that sends the customer's Messages API requests. It must not be the project where you saved your own bucket. Have your account team set up the sending projects; each one must have no EFS bucket set, and no other organization may use it for EFS.

**The customer's project already held EFS buckets.** One project can hold EFS buckets for a single organization, and buckets you set on a profile are counted as yours. If a different organization had EFS buckets there within the last 33 days, ask the customer to use a separate project.